Transcripts that stay stored until their owner deletes them are normal behavior for sessions in the Claude Managed Agents beta, where a session is a stateful resource. As for zero data retention (ZDR), the feature as a whole falls outside eligibility. The one case that is excepted combines two conditions, Legacy ZDR and self-hosting, so it covers only self-hosted Managed Agents under Legacy ZDR.